Clear answers for readers and documentation that keeps pace with a changing product are the two outcomes that the Claude Marketplace listing for Mintlify attributes to its Claude-powered assistant and agent. On the question of what those outputs rest on, the listing tells customers: "Every answer and update stays grounded in your own docs and API specs." Mintlify is a knowledge platform for creating and sharing documentation, and Claude powers both of these parts of it.